The best results from an agent come from the room it has to improvise, according to the engineers behind a Claude-based autonomous cyber investigator. For that reason they advise leaving low-level judgment calls unconstrained and placing hardcoded guardrails at the orchestration layer, where the steps an agent must always follow are set. The advice was published in Anthropic's July 22, 2026 article as a best practice from the Outtake team, which built the Recon Agent.